**What base URL and headers do I need to manage Workload Identity Federation resources on Claude Platform over HTTP?**

The Admin API endpoints for Workload Identity Federation (WIF) all sit under `https://api.anthropic.com/v1/organizations/`. That prefix covers the three WIF resource types: service accounts, federation issuers and federation rules. It is the same path prefix that the rest of the Admin API uses.

Each request must carry two things. One is the API version header. The other is an access token, specifically an OAuth bearer token with the `org:admin` scope, sent in the `authorization: Bearer` header. Anthropic grants that scope only to users and service accounts with the admin role. The scope covers the whole organization, and these endpoints ignore any workspace binding on the token.